When asked whether the current organization is free of protected health information (PHI), certain companies preparing to offer Enterprise Frontier Safeguards (EFS) on Claude Platform shouldn't give that confirmation at all, not in the Verification Portal and not by way of their account team. They use EFS in a new organization. The companies affected are those that have both Legacy Zero Data Retention (ZDR) and a Business Associate Agreement (BAA) with Anthropic.